**Following a regulatory change through the regulatory-legal plugin**

The regulatory-legal plugin is one of the practice-area plugins in Anthropic's Claude for Legal repository on GitHub (anthropics/claude-for-legal). Its commands cover the path from noticing a regulatory change to proposing an edit to a policy.

Setup comes first. `/regulatory-legal:cold-start-interview` covers three subjects: the watchlist, the policy index and materiality. Matter workspaces are managed at the practice level with `/regulatory-legal:matter-workspace`.

Monitoring happens in two ways. A lawyer who wants to know what has changed right now runs `/regulatory-legal:reg-feed-watcher`, which checks the regulatory feeds and reports what is new. The reg-change-monitor agent runs on a schedule instead, sweeping the regulatory feeds and applying a materiality filter.

Once a change is in hand, `/regulatory-legal:policy-diff` diffs it against the policy library. To see what has been flagged and not yet closed, the lawyer opens the gaps tracker with `/regulatory-legal:gaps`, a command that runs the skill named gap-surfacer.

Closing a gap is the job of `/regulatory-legal:policy-redraft`. Its output is a marked-up redraft of the policy, and that redraft is a proposal for the policy owner to review. A separate command, `/regulatory-legal:comments`, reviews open comment periods and deadlines for NPRMs (notices of proposed rulemaking).

As with all Claude for Legal plugins, every output is a draft for attorney review. It is not legal advice, a legal conclusion or a substitute for a lawyer, and the plugins do not represent Anthropic's legal positions.